A clock in the Claude Code status line, the script-driven bar at the bottom of the interface, can fall behind while the main session sits idle. The events that normally re-run the script may stop arriving, as when a coordinator is waiting on background subagents. Segments based on time or on outside data then need a fixed timer alongside the events. The setting that adds one is `refreshInterval`, given in seconds (minimum `1`):

```json
{
  "statusLine": {
    "type": "command",
    "command": "~/.claude/statusline.sh",
    "refreshInterval": 1
  }
}
```